**Q: I've heard the marketing feature in Claude for small business prepares the posts but leaves the sign-off to me. Do I have that right?**

That's correct. The marketing workflow in Anthropic's Claude for small business can build a two-week posting calendar, and everything in it is submitted for your approval. The calendar uses product shots taken from your store and comes with written captions. Anthropic describes the broader marketing role as getting campaigns planned, made and measured. The approval step matches how the rest of Claude for small business is described: Claude drafts and prepares the material, and the owner makes the calls and signs off.